Results from `client.beta.organization.spend_limits.effective.list(...)` can be looped over directly in the Python SDK to display a Claude Enterprise member's spend next to the cap that applies to them. Check that `scope.type` equals `"user"` before reading `scope.user_id`. In the Spend Limits API a null `amount` means no cap, so `amount or "unlimited"` yields a readable label.

```python
client = anthropic.Anthropic()

effective_limits = client.beta.organization.spend_limits.effective.list(
    user_ids=["user_01AbCdEfGh"], period=["monthly"]
)

for effective_limit in effective_limits:
    scope = effective_limit.scope
    if scope.type == "user":
        amount = effective_limit.amount or "unlimited"
        print(f"{scope.user_id}: {effective_limit.period_to_date_spend} of {amount}")
```